**`parseIntent` in the Zoom plugin's sample Team Chat bot**

`parseIntent` is a function in the Zoom plugin's sample Team Chat bot, from Anthropic's knowledge-work-plugins repository, that decides whether an LLM reply is a structured intent. If the trimmed text starts with `{`, it parses the reply with `JSON.parse` inside a try/catch and returns the object. A reply that is not JSON, or that fails to parse, comes back as a `text_response`.

```javascript
function parseIntent(llmResponse) {
  try {
    if (llmResponse.trim().startsWith('{')) {
      const intent = JSON.parse(llmResponse);
      return intent;
    }
  } catch (e) {
    // Not JSON, regular text response
  }

  return { type: 'text_response', message: llmResponse };
}
```